In the week before a city marathon, runners flood the event's chatbot with questions about the participant guide. For every question, the Python backend reads the same PDF from disk, encodes it as base64 and includes it in the request so that answers can point to pages.

The Files API removes the repetition. Upload the guide once, keep the `id` that the upload returns, and reference it as `file_id` in each Claude API citation request:

```python
cited_response = client.messages.create(
    model="claude-opus-5-6",
    max_tokens=1024,
    messages=[{
        "role": "user",
        "content": [
            {
                "type": "document",
                "source": {"type": "file", "file_id": file_id},
                "title": "Participant guide",
                "citations": {"enabled": True},
            },
            {"type": "text", "text": "Where is bib pickup?"},
        ],
    }],
)
```

Plain text documents can be referenced by `file_id` in the same way. One limit applies to PDFs however they are supplied: Claude can't cite images, so a scanned guide with no extractable text cannot be cited.